**Q: Believe it or not, we're still on Claude Sonnet 3.7 and jumping straight to Claude Sonnet 5.6. Our validator rejects any stop reason it doesn't recognize. Is there one about running out of context that we should add?**

Yes, add `model_context_window_exceeded`. A stop reason is the value in a Messages API response that says why generation ended, and Claude Sonnet 5.6 returns this one when a response fills the context window. The change is one of the migration steps for Claude Sonnet 4, and those steps also cover earlier Sonnet models such as Claude Sonnet 3.7, so your code is affected. Put the value in your validator's list and in whatever logic branches on stop reasons.